**How the sentry-api skill addresses Sentry's REST API**

Anthropic's claude-tag-plugins GitHub repository holds plugins that connect @claude to SaaS services. Its `sentry` plugin includes a `sentry-api` skill, whose endpoint reference lives at `sentry/skills/sentry-api/references/api.md`. That file sends every request to `${SENTRY_URL}/api/0/` with these headers:

```
Authorization: Bearer ${SENTRY_TOKEN}
Content-Type: application/json     # on any request with a body
```

Sentry's official API documentation is at `https://docs.sentry.io/api/`.

Four placeholders recur in the paths. `{org}` and `{project}` are slugs, which are strings such as `acme` and `backend`. `{issue_id}` is an issue's numeric ID, and `{event_id}` is an event's 32-hex-character ID. Most endpoints accept a trailing slash, and a few require it.

Organizations come first. `GET /api/0/organizations/` lists the orgs the token can see, and `GET /api/0/organizations/{org}/` gives one org's details. Beneath that path, `projects/` lists the org's projects (with `cursor` and `query` parameters), `repos/` lists source repositories linked for commit and release linking, `environments/` lists environments seen across the org, and `tags/{key}/values/` returns the distinct values of a tag key org-wide.

Projects have their own root. `GET /api/0/projects/` returns every project the token can access, across organizations. A single project at `/api/0/projects/{org}/{project}/` answers GET, PUT and DELETE, and the PUT body can carry fields such as `name`, `slug`, `platform`, `subjectPrefix` and `resolveAge`. Its sub-paths include `keys/` for client DSNs (GET and POST), `environments/`, `releases/`, `filters/` for inbound data filters, and `users/` for users seen in error events, searchable with `query` by email, id, ip or username.